An External Storage is Anthropic's record of your bucket, not the bucket itself. Admin API requests on that record get the `anthropic-beta: efs-2026-10-01` header automatically when they come from the `ant` CLI or an Anthropic SDK. The automatic header doesn't extend to workspace requests that set `inference_data_privacy`, where the caller supplies `efs-2026-10-01`. Both kinds of request occur when you set up customer-owned storage on Google Cloud Storage for Enterprise Frontier Safeguards (EFS), which is in beta on Claude Platform.